**Q: If I overwrite a file in our Enterprise Frontier Safeguards S3 bucket with a corrected copy, that wipes the old content, right?**

It doesn't. In a customer-owned Amazon S3 bucket for Enterprise Frontier Safeguards (beta), a replaced file stays behind as an earlier version, and so does a file that was simply deleted or that expired. The earlier version lasts for the `ReviewExpiryDays` number of days again (`review_expiry_days` in Terraform, default 2,555). For a summary, it lasts at most 3 days.

To remove a file at once, delete all of its versions. An overwrite or a plain delete leaves an earlier version in the bucket until that period ends.